**Goal-oriented playback mode**

Goal-oriented is a playback mode for recorded computer use demonstrations, described with Strict and Adaptive in Anthropic's May 13, 2026 article "Best practices for computer and browser use with Claude". In this mode Claude is told to focus on the end result and treat the recorded steps as hints rather than instructions. Anthropic says it is useful when the UI changes frequently but the goal stays the same. The article suggests using a model to summarize the recorded demonstration and then passing that summary to the computer use model.